**The `/seo-audit` skill: purpose, trigger and inputs**

The Marketing plugin in Anthropic's GitHub repository anthropics/knowledge-work-plugins includes a skill named `seo-audit`, run with the command `/seo-audit`. SEO stands for search engine optimization, and the skill performs a comprehensive audit of it: keyword research, on-page analysis, content gaps, technical checks and competitor comparison. The result is a prioritized action plan, divided into quick wins and strategic investments, that a marketer can execute immediately.

The skill's argument hint, the pattern that shows what to type after the command, is:

```
argument-hint: "<url or topic> [audit type]"
```

Typing the command is one way to start it. The skill is also triggered when a user asks for an SEO audit, keyword research, a content gap analysis, a technical SEO check or a competitor SEO comparison.

Before the work begins, the skill tells Claude to gather four inputs and, if they are not provided, to ask before proceeding. The first is the URL or domain to audit, which can instead be a topic or keyword in keyword research mode. The second is the audit type. The third and fourth are optional: target keywords or topics, and competitors to compare against.

Five audit types exist. A full site audit is the end-to-end review and the default when no type is specified. Keyword research identifies keyword opportunities for a topic or domain. Content gap analysis finds topics that competitors rank for and the user does not. A technical SEO check examines crawlability, speed, structured data and infrastructure issues. A competitor SEO comparison benchmarks the site head-to-head against specific competitors.